A summary, rather than the whole conversation, is what gets recorded in HubSpot when an email thread is logged by Anthropic's Small Business plugin. The summary is stored in `hs_email_text`, the thread's subject in `hs_email_subject`, and the latest message time in `hs_timestamp`. The record is tied to the deal and to the contact or contacts. This happens on the email path of the `crm-autopilot` skill, and the activity type is the Email engagement, `EMAIL`.